**People walk away from their Claude Code cloud sessions and the slots on our self-hosted runners stay occupied. Is there an inactivity cutoff?**

Set `--release-idle-session-min <n>`. Once a turn finishes, or the session is waiting for the user's action, the runner frees the slot after N minutes of inactivity. The default is `0`, which disables it. The environment variable `SELF_HOSTED_RUNNER_SESSION_IDLE_MS` does the same job in milliseconds.

Some sessions don't count as idle, so pair it with `--kill-session-after-min`, which limits a session's wall-clock time. A finished background task keeps the session busy for at most the `SELF_HOSTED_RUNNER_BG_RESULT_GRACE_MS` window. To delay a release, set `--hold-idle-file` (v2.1.311 or later), a file your host keeps changing to hold an idle session. Self-hosted environments are in public beta on Team and Enterprise plans.